Does your own Claude usage need to be separated into a different organization from the one handling end-customer traffic? Your account team can answer that, and Anthropic support can if you have no account team. The organization serving end customers is the one where their records get created, with one condition: on a cloud platform, the platform decides both the holding organization and the way IDs are sent. These records, one per end customer, are user profiles.